**Timelines, deposition outlines and brief sections**

To create or update a chronology from declared sources and uploads, a litigator using Anthropic's Claude for Legal runs `/litigation-legal:chronology`, the Chronology Builder. An outline for a deposition, tied to case theory and including documents and impeachment, comes from `/litigation-legal:deposition-prep`, the Deposition Prep agent. A section of a brief written in house style and consistent with case theory is drafted by `/litigation-legal:brief-section-drafter`, the Brief Section Drafter. The three share the `litigation-legal` plugin.